**It's only three rows of numbers in a pitch deck. Surely lining them up with tabs in a text box is fine for something that small?**

Not under the Pitch Agent's pitch-deck skill. Its PowerPoint XML Reference in anthropics/financial-services says flatly: "There is no acceptable use case for pipe/tab-separated tabular data in a pitch deck." No exception is made for small data sets.

The reference gives three reasons against text-based "tables". The recipient cannot edit them, they will misalign when fonts change, and they signal amateur work. Your three rows should be an actual table object, which the same reference says to create with the python-pptx library.